A trainee advisor hasn't got a household's positions yet but wants to see the stress-test output, so he suggests saving a made-up mix of funds marked as a sample. The portfolio-rebalance-review skill in Anthropic's Claude for Financial Advisors plugin tells Claude never to save a portfolio built on positions the advisor didn't supply. The holdings gathered in Step 1 are the only book that either of the skill's writes may carry. The single addition allowed is a proxy or exclusion that the advisor named for a position that wouldn't resolve. Stand-in, sample and illustrative positions are barred under the household's name or any other, however clearly they are labelled. With none of the household's own holdings in hand there is nothing to build from, and the skill points back to Step 1's rule of asking and stopping.